The same pop-up about calibrating the scale derails a coffee roaster's agent every week, and its grouped clicks often finish with no look at the result. The developer has been pasting reminders into individual user messages.

With Claude's computer use tool, the system prompt is the place for both reminders. Problems that keep recurring, and tasks known in advance, get explicit tips there. So does a request to close every batch action, meaning several tool calls in one turn, with a screenshot. In the Python SDK:

```python
response = client.messages.create(
    model="claude-opus-5-5",
    max_tokens=4096,
    system=(
        "If the scale calibration pop-up appears, dismiss it and continue. "
        "End each group of actions with a screenshot so you can verify the result before continuing."
    ),
    messages=messages,
    tools=[{"type": "computer_toolset_20260801"}],
)
```

The API combines this `system` text with the computer use system prompt that it generates for the request.